Stepping into a Claude Managed Agents session from a terminal means following it live, sending it messages, and allowing or denying any tool calls that are waiting. The ant CLI gained a command that does these things in version 1.32.0, according to Anthropic's September 10, 2026 changelog. That command is `ant beta:sessions connect`:

```
ant beta:sessions connect
```